A faceted shared key in `lesson.json`, the lesson file of Anthropic's `k12-lesson-plan-creation` skill, is a registry entry shaped `{teacher: …, student: …, stimulus: [blocks]}`. On a student page it renders its `student` facet first, then any `stimulus` blocks, and nothing else, so the task comes before the material it works on. When `student` is `null`, nothing prints there, which is how oral or teacher-led tasks stay off the worksheet.